**Three fields, no code fences: specifying Claude's moderation reply**

Whether a message should be moderated, which categories it violates, and why: these answers map to three JSON fields in a Claude moderation prompt. `violation` is a Boolean, `categories` lists the violated categories, and `explanation` is optional, included only if a violation exists. The prompt demands ONLY that JSON object and forbids markdown formatting and code fences. Just before the format, it tells Claude, "It's important that you remember all unsafe categories and their definitions." This wording belongs to Anthropic's Python function `moderate_message_with_definitions`, which moderates text through the Claude API using categories paired with definitions.